**Choosing between the SDK thread helper and the raw `thread` field**

There are two ways to run a message thread, the beta Claude Messages API feature in which the server holds a conversation briefly so that later requests carry only new messages.

**Check the model first.** In the Claude 5 series, support covers claude-fable-5, claude-fable-5-1, claude-fable-5-2, claude-mythos-5, claude-mythos-5-1, claude-mythos-5-2, claude-opus-5, claude-opus-5-5, claude-opus-5-6, claude-sonnet-5, claude-sonnet-5-5, claude-sonnet-5-6 and claude-haiku-5-5. claude-mythos-preview and several 4-series models are supported as well.

**Pick the helper** if you want the SDK to handle the mechanics. It assembles each request, adds the beta header, tracks the whole conversation, and resends that conversation when the API can no longer continue the thread. Its limit is persistence. The copy it keeps is in memory and lasts only while the helper object exists, so a conversation that must outlive the process needs storage of your own.

**Set the field yourself** if you work with cURL, the CLI or ordinary SDK requests. The opening request is your current one, with the full conversation, `system` and `tools`, plus the `message-threads-2026-08-12` beta header and this field:

```json
"thread": {"type": "create"}
```

The API stores the conversation, Claude's reply included, under that response's `id`. From there you send the header on every request of the thread, track each new `id` and write the replay path.

**Decide on caching either way.** A thread reduces what each later turn uploads, but it caches nothing by that fact alone. Pass the optional top-level `cache_control={"type": "ephemeral"}` (Python form) to ask for prompt caching on every turn, or add your own cache breakpoints.